**Is any model past beta for server-side conversation threads?**

A developer who wants to stop uploading the whole conversation on each Messages API turn might look for a Claude model where that ability has left beta. No supported model offers it that way. The feature in question, message threads on Claude Platform, carries beta status across all models that support it, including `claude-fable-5-2` and `claude-opus-4-5-20251101`. Switching models does not remove the requirement to send its beta header.